Strict tool use supports six Claude 4-series models. Four are Opus models: `claude-opus-4-8`, `claude-opus-4-7`, `claude-opus-4-6` and `claude-opus-4-5-20251101`. The remaining two are `claude-sonnet-4-6` and `claude-haiku-4-5-20251001`. The feature is enabled on the Claude API by setting `strict: true` on a tool definition, which makes Claude's tool inputs follow the tool's JSON Schema. Separate structured outputs guidance applies to Claude 5.5 and earlier models, a group that includes these six.